The Owner of a small game studio's Claude Team organization has decided that her producers should be able to brief Claude once and let it work on several pieces in parallel. She wants to know which switch to flip and what to write in the announcement.

She is enabling the new version of Claude projects, in public beta on Team and Enterprise plans. It needs Chat and Cowork unified, in Organization settings > Capabilities, and Claude Code cloud sessions turned on. The step that turns Projects on for the organization is turning on Project coordinator.

Her announcement can be short: open Projects in the sidebar on the web, in Claude Desktop, or in Claude Mobile, and select "New project." On Enterprise plans, a user whose custom role has Owner access can also turn it on.